Only a handful of the essays that a history teacher's grading tool submits in bulk cover violent events. To protect just those, the developer considers adding backup models to them and leaving the rest of the batch unchanged.

On the Claude API, that small addition would cost the entire submission. The `fallbacks` field belongs to server-side fallback, a beta feature in which the API retries a refused request on another model, and batch requests don't support it. One request that sets the field is enough for the whole batch to be rejected with a 400 `invalid_request_error`, including the essays that never set it.

The grading tool should build every batch request without `fallbacks`. If some essays come back refused, the tool retries those requests afterward.